Error reports from a furniture-assembly helper show the customer's question and Claude's answer. The developer wants to add the `request-id` HTTP header to each report, yet his code only handles the parsed message from `client.messages.create()`.

The Anthropic Python SDK exposes the raw HTTP response through the `.with_raw_response` property, which exists on resources such as `client.messages` and on the client itself. It gives access to headers and other metadata.

```python
from anthropic import Anthropic

client = Anthropic()

response = client.messages.with_raw_response.create(
    max_tokens=1024,
    messages=[{"role": "user", "content": "Which screws attach the shelf?"}],
    model="claude-opus-5-6",
)

request_id = response.headers.get("request-id")
message = response.parse()
print(request_id, message.content)
```

No second request is needed for the answer. `response.parse()` returns the object that `messages.create()` would have returned, so the existing code that reads `message.content` continues to work.